Many additions landing in a single round would normally violate the one-change-per-round rule of `/claude-api hillclimb`, which tunes a Claude-powered app against a fixed eval. One case is deliberately exempt. When failure categorization finds a dozen small dimensions (at most 2 failures apiece) that the tuned artifact does not cover at all, minimal coverage for each is drafted in parallel and the whole batch is applied at once. This one-shot round is named a breadth pass.